The Claude Code team saw its roles blur as Claude and AI reshaped who did what, Fiona Fung said at Code w/ Claude SF 2026. Product managers (PMs) coded a lot, which she called fun to see. Nontraditional coders were able to do more engineering with Claude, and engineers took on work such as content and design that traditionally was not on the technical side.